`/review-replies` is a command in the Windsor.ai for Local Business plugin for Claude. It works in three steps. First it finds Google Business Profile reviews that have no owner reply, then it drafts replies to them, and finally it publishes those replies. Publishing happens after the user approves the drafts.